Which attributes does a given span carry, and which span is its parent? Anyone working with Claude Platform's OpenTelemetry traces can settle such questions in one place, where span names, parent and child relationships and per-span attributes are all defined. That place is the span reference, and its address is `https://platform.claude.com/docs/en/api/opentelemetry/spans.md`.